`kid` and `alg` drive the signature check on a Claude Managed Agents workload authorization grant, a short-lived agent JWT in beta. Use the issuer's key identified by `kid` to verify the signature. The grant's `alg` must equal that key's `alg`, which is currently `ES256`. Never accept `none` or an HMAC algorithm. A decoded header looks like this:

```json
{
  "alg": "ES256",
  "typ": "oauth-wag+jwt",
  "kid": "key-..."
}
```